**Using an AWS named profile for Bedrock credentials**

Developers who already use the AWS CLI can have Claude Desktop on 3P, the app's third-party inference deployment, take its Amazon Bedrock inference credentials from an AWS named profile. This approach needs AWS CLI v2 and a pushed `~/.aws/config` on each device. The administrator supplies the profile's name as a string in the **AWS profile name** setting. The configuration key for it is `inferenceBedrockProfile`, supported from version 1.2581.0.